If your authorization server's token endpoint gets a call for every request Claude makes through Claude Tag's federated agent access, its tokens probably aren't being cached. As things work now (this may change), that happens in three cases: the server states no lifetime, the lifetime is under 5 minutes, or it exceeds one day. Long-lived tokens thus get no more reuse than very short ones. Check the `expires_in` value that the server returns.